**Two instances of my Zoom app are supposed to talk to each other. What do I listen for, and how do I read what arrives?**

The Zoom Apps SDK has two communication events, described in the events reference of the partner-built Zoom plugin for Claude. `onConnect` fires when another app instance has connected. `onMessage` fires when a message is received from a connected instance. The content of that message sits in `event.payload`, and the reference reads it with `JSON.parse(event.payload)`.

```javascript
zoomSdk.addEventListener('onConnect', (event) => {
  console.log('Other instance connected');
});

zoomSdk.addEventListener('onMessage', (event) => {
  const data = JSON.parse(event.payload);
});
```

Put `onConnect` and `onMessage` in the `capabilities` array of `zoomSdk.config()`, then add these listeners once configuration has succeeded.